An engineering manager is planning to swap a stronger AI model into an internal tool and wonders whether the rest of the system can stay exactly as it is. Meir Amiel, Salesforce's President and Chief Trust and Infrastructure Officer, took up this question in an interview Anthropic published on December 18, 2026, when asked how more capable models change what he needs from the systems around them.

His view was that the two move together. Models have become more capable, he said, and "as their capabilities increase, the bar for the surrounding system has to rise too." He also named what has to be in place and when: "Security, privacy, and controls need to be built into the architecture from the beginning." For the manager, following Amiel's reasoning means treating those three things as part of the initial design rather than assuming the old setup is still enough.